An afternoon of searching for an installer has turned up nothing for a developer who wants to run an esports-statistics agent's whole service, storage included, in her company's data center. A colleague mentions that another team may already have been approved.

What she wants is self-hosted Claude Managed Agents, where you host both the service and the sandboxes. The download is available on request, and there are two routes to it. If her organization has no access yet, she contacts the company's Anthropic account team to request it. If she belongs to a Claude Console organization that already has access, she signs in to the Claude Console at https://platform.claude.com and switches to that organization. Given the colleague's hint, checking the organizations she belongs to in the Claude Console is a quick first move. With the download in hand, she can start a server and run a first session.